**Q: My habit is to give Claude Cowork just the topic for a research brief and add citations afterward. That's fine, isn't it?**

Anthropic's Claude Cowork product guide advises against both halves of that habit. It says to tell Claude Cowork who the reader is and what decision the brief should support, not just the topic. Its example prompt asks for "a two-page brief for our product leads" that covers trends, competitor differences, gaps and two recommendations. On citations, the guide's advice is to ask for them from the start, because "retrofitting them is painful." The example handles this in the first request, with the sentence "Cite the source file for each claim."